**Learning who runs a tool, and what it was asked, through Inference hooks**

Who provides or runs a tool is reported to an Inference hooks server (Claude Enterprise only) on just one kind of request: the tool call frame, which Anthropic sends before the calls execute. On a prompt frame that object, `tool_info`, is missing from the block instead of being set to `null`. The model's arguments (`input`), the tool's name (`tool_name`), and the identifier that links the call to its result (`id`) belong to the same block wherever it appears. That block's `type` is `tool_use`.